Priya runs a five-person agency whose deals live in HubSpot, whose mail runs on Gmail and whose staff talk in Slack. She asks whether Anthropic's sales plugin, in the knowledge-work-plugins repository, can work with those tools. All three appear among its example connectors, the links between the plugin and outside tools.

In the CRM (customer records) category, the examples are HubSpot, Close and Salesforce, which enable opportunities, accounts, contacts and record updates. For email and calendar, the examples are Gmail, Google Calendar, Calendly and Microsoft 365, which enable customer threads, drafts, meetings and booking. For chat, Slack and Microsoft Teams enable team context and summaries posted to channels.

Salesforce and Microsoft 365, which covers Teams, must be enabled in Claude by an organization's admin before people can sign in.